`raw.headers["request-id"]` is read without `await` in both versions of this async example for the `anthropic` Python SDK, and the request line is identical too. What 1.x changes are the two body reads. `raw.text` becomes an awaited method call, and `raw.parse()` gains an `await`, because `.with_raw_response` on an async client now returns `AsyncAPIResponse`.

```python
# 0.x
raw = await client.messages.with_raw_response.create(...)
print(raw.headers["request-id"], raw.text)
message = raw.parse()

# 1.x
raw = await client.messages.with_raw_response.create(...)
print(raw.headers["request-id"], await raw.text())
message = await raw.parse()
```